An app built from several Zoom module clients should give every module its own unique port when its servers come up. Bringing a server up takes one awaited call, whose return value is the server handler/address:

```ts
await client.start()
```

This is the start-up step for Zoom Rivet, in which `client` is a module client such as `ChatbotClient` or `TeamChatClient`, according to the rivet-sdk skill of the Zoom plugin in anthropics/knowledge-work-plugins.